Teaching engineers to write good prompts mattered more for the next stage than raw tooling did, Spotify's team said in Anthropic's customer case study. To speed up client engineering, the company intended to bring automated code changes to its macOS and iOS codebases. To raise success rates and code quality, it looked to tie Claude Code more deeply into its Continuous Integration infrastructure. These were plans and expectations at the time, and they concerned Spotify's background coding agent built on the Claude Agent SDK.